# `options.dir` for `renameSession()`, `tagSession()` and `forkSession()`

`options.dir` is an optional string accepted by three session functions in the TypeScript Agent SDK: `renameSession()`, `tagSession()` and `forkSession()`. It holds the project directory path for the session being renamed, tagged or forked. The default is `undefined`, and when the field is omitted each function searches all project directories for the session with the given UUID.

```typescript
import { renameSession } from "@anthropic-ai/claude-agent-sdk";

// sessionId is the UUID of an existing session
await renameSession(sessionId, "Billing fix", { dir: "/path/to/project" });
```